HCP Terraform is one example of a remote backend suited to state from the Anthropic Terraform provider (`anthropics/anthropic`). Two others are S3, paired with a KMS key and least-privilege IAM, and GCS, paired with a customer-managed key. These are examples, not an exclusive list. Whichever you pick should be encrypted, versioned, access-logged, access-controlled and able to lock, and it should be set up so that only the pipeline applying the state can read it.